"Finish every read in this turn" is a rule in the pre-meeting skill of Claude for Financial Advisors. Claude must do a read inline, meaning itself and not through a subagent, when the dispatch errors, is refused because the concurrent-subagent limit is reached, returns `CANNOT CALL`, or has not come back by the time the turn would end. The inline read uses the same system, tools, schema and window. The research-platform read is excepted and has its own rules. An `IDENTITY MISMATCH` is not outstanding, being a question for the advisor, and none of these failures is fixed by dispatching the same read again.